An analyst planning a multi-state review wants a quick sense of what has been gathered for each state and how hard each state's website is to download from. The state Medicaid policy checklist in the fraud-detection skill of Anthropic's anthropics/healthcare repository (`state-policy/STATES.md`) gives this in one table. Each row holds a completion checkbox, the state, the discovered index URL, a number under "PDFs", and notes.

```
| | State | Index URL (discovered) | PDFs | Notes |
```

Among the rows from NY through MN, the "PDFs" column shows about 60 for New York, 1 for Michigan, and between 13 and 18 for every other state. The notes describe how each state publishes policy, including whether curl, the command-line download tool, works or whether a browser is needed.